**Q: Which Confluence endpoints handle a space's settings, its theme, and locking down who can view or edit one page?**

These are all v1 endpoints in the Confluence Cloud REST API, per the confluence-api skill in Anthropic's claude-tag-plugins repository:

```
GET/PUT        /rest/api/space/{key}/settings
GET/PUT/DELETE /rest/api/space/{key}/theme
GET/PUT        /rest/api/content/{id}/restriction
```

The settings endpoint reads and updates space settings, `routeOverrideEnabled` being one of them. The theme endpoint is the only one of the three listed with DELETE as well as GET and PUT. Both are addressed by the space key. Page-level view and edit restrictions are handled on the content itself, so the restriction endpoint takes the page's ID in place of `{id}`.